"Our developers got faster, and now my sellers are behind." A sales enablement lead at a software company has this complaint and wonders whether anyone else has hit the same wall. Impel, which builds AI solutions for automotive dealers and OEMs, did. Anthropic's case study on Impel says the company's training problem started with its own success. Once Impel's product and engineering teams adopted Claude Code, they became, in the team's words, "10x engineers." Features then shipped faster than Impel's 150-plus customer-facing reps, out of nearly 500 employees, could learn to sell and support them. The case study says presentations and FAQ documents were never going to close that gap. Impel's response was a dealer roleplay agent built with Claude, on which reps practice conversations before having them with real dealers.